A message in Claude Code saying that Claude Security won't work until Python is installed means that no `python3` was found on `PATH`. A message that names a specific Python version means that the first `python3` on `PATH` is older than the required 3.9. Both are forms of the Python warning shown when the Claude Security plugin's `/claude-security` menu opens, since the plugin needs `python3` 3.9 or later.